**Claude Code on Bedrock gives me a 1M context window now. How do I go back to 200K?**

Set the environment variable `CLAUDE_CODE_DISABLE_1M_CONTEXT=1`. In Bash or Zsh:

```bash
export CLAUDE_CODE_DISABLE_1M_CONTEXT=1
```

With it set, Claude Code on Amazon Bedrock keeps a 200K token window in place of the 1M default. The variable matters for models that run with 1M tokens out of the box: the Fable models, Sonnet 5 and later, and Opus 4.7 and later on both the Invoke API and the Mantle endpoint, plus Haiku 5.5 on the Invoke API. Leaving off the `[1m]` suffix won't shrink the window for these models, since they don't need the suffix to reach 1M.